**Test plan: response handling for schema-bound calls on Claude Opus 5.6**

Scope: a client that uses structured outputs (JSON responses that follow a schema) or strict tool use (custom tools marked `strict: true`) on the Claude API, moving from Claude Opus 4.1 through 5.5, Claude Sonnet 5.5 or Claude Sonnet 5. Upgrade to the latest SDK version first, then feed each simulated response to the handler.

| Simulated response | Passing behavior |
|---|---|
| Stop reason `end_turn` | Uses the JSON output |
| Stop reason `tool_use` | Runs the tool calls |
| JSON present, stop reason other than `end_turn` | Doesn't use the JSON |
| Tool call present, stop reason other than `tool_use` | Doesn't run it |
| Stop reason `schema_enforcement_failed` | Discards the response and retries up to a fixed cap |
| Two `text` blocks, the first with unfinished JSON | Parses the last block |
| Optional fields, or any strict tool input fields, shuffled | Looks values up by key |
| `client.messages.parse()` raises a JSON error (Python, TypeScript) | Catches it |
| Stream silent for 30 seconds | Keeps the connection open |
| Streamed tool call with no `content_block_stop` event | Neither runs it nor sends it back |

The `schema_enforcement_failed` row deserves its own test. Schema mismatches are rare, and none of the starting models listed above returns that value, so existing code may have no branch for it. A deployment on Amazon Bedrock needs a different case, because Bedrock reports the mismatch as an error instead of a stop reason.

For the streaming rows, remember that Claude Opus 5.6 delivers schema-bound output in larger pieces. The fixture for the unfinished tool call should also come in a variant that closes with an `error` event, which is how such a stream can end.